A dishwasher manufacturer's support lead wants to see exactly what the Claude-powered troubleshooting assistant said on the drain pump cases after tuning finished. The developer's copy of the results page was built before the last round, and he considers pasting outputs into a spreadsheet by hand.

The hill-climbing workflow for Claude apps (`/claude-api hillclimb`) already produces the right artifact. When the loop ends and `narrative.md` has its final rewrite, `report.html` is regenerated one last time, with either the full builder or the lite builder. It is the file to point people at for per-case detail.

What the support lead finds depends on the builder. The full viewer shows transcripts, while the lite version points to trace files. Either way, the developer sends a path or link to the regenerated `report.html` and skips the spreadsheet.